Before a company reports, an analyst using Claude for Financial Services can get scenario analysis and key metrics from `/earnings-preview`, the earnings-preview skill. After the results, `/earnings` runs earnings-analysis to produce the quarterly update report, and `/model-update` runs model-update to bring new data into a financial model. Starting coverage uses `/initiate`, the command for initiating-coverage, whose output Anthropic describes as "Institutional-quality initiation reports". These four skills are in the equity-research vertical plugin.